There are two ways to give a region such as `us-east-1` to an Anthropic SDK client for Claude in Amazon Bedrock (`bedrock-mantle`): set the `AWS_REGION` environment variable, or pass the region in code at client creation. The in-code route requires the spelling that matches the language, with underscores and capitals exactly as shown:

| Language | How the region is written |
| --- | --- |
| Python | `aws_region="us-east-1"` |
| TypeScript | `awsRegion: "us-east-1"` |
| C# | `AwsRegion = "us-east-1"` |
| Go | `bedrock.MantleClientConfig{AWSRegion: "us-east-1"}` |

C# and Go are easy to confuse, since `AwsRegion` and `AWSRegion` differ only in capitalization.